# Design note: signing MCP Registry logins with Google KMS

**Context.** Our team publishes a server to the official MCP Registry, which is in preview, under our domain's namespace. Our infrastructure is on Google Cloud, so the `mcp-publisher` CLI will sign with an Ed25519 key in Google KMS through its `google-kms` subcommand.

**Key setup.**

```bash
MY_DOMAIN="example.com"
MY_PROJECT="myproject"
MY_KEYRING="mykeyring"
MY_KEY_NAME="mykey"

gcloud auth login
gcloud config set project "${MY_PROJECT}"
gcloud kms keyrings create "${MY_KEYRING}" --location global
gcloud kms keys create "${MY_KEY_NAME}" --default-algorithm=ec-sign-ed25519 --purpose=asymmetric-signing --keyring="${MY_KEYRING}" --location=global
gcloud auth application-default login
```

The last command is separate from `gcloud auth login`. It enables Application Default Credentials (ADC), which let the publisher tool sign.

**Chosen method: HTTP.** One command runs twice.

```bash
mcp-publisher login http google-kms --domain="${MY_DOMAIN}" --resource="projects/${MY_PROJECT}/locations/global/keyRings/${MY_KEYRING}/cryptoKeys/${MY_KEY_NAME}/cryptoKeyVersions/1"
```

The first run displays the public key as an "Expected proof record", `v=MCPv1; k=ed25519; p=${PUBLIC_KEY}`. We copy that line into `./mcp-registry-auth`, host the file at `/.well-known/mcp-registry-auth` on our domain, and repeat the command to log in.

**Alternative considered: DNS.** The command differs by a single word, `dns` in place of `http`.

```bash
mcp-publisher login dns google-kms --domain="${MY_DOMAIN}" --resource="projects/${MY_PROJECT}/locations/global/keyRings/${MY_KEYRING}/cryptoKeys/${MY_KEY_NAME}/cryptoKeyVersions/1"
```

With DNS, the proof is a TXT record entered in the DNS provider's control panel. It has to sit on the domain apex (`example.com`) and not beneath a selector like `_mcp-registry.example.com`. The record can need several minutes to propagate, and the login that authenticates us is run only after that. We picked HTTP because our team deploys to the website but does not manage the DNS control panel.